**Applying your own transcript settings to Zoom recordings**

A developer who wants Zoom recordings transcribed with their own transcript settings can pull the recording files out first and transcribe them separately. Downloading or exporting is done through the Zoom REST API, and the resulting files become the input to Zoom AI Services Scribe. In the Zoom plugin for Claude, the Scribe Transcription Pipeline use case labels this pattern "Zoom recording re-transcription".